Registry API v1 GA, the general availability of version 1 of the MCP Registry API, was listed as Ideating in the MCP Registry Working Group charter last updated on 2026-07-30, with its target date given as TBD. In the same list of Model Context Protocol (MCP) registry work items, Server Card / `server.json` alignment was In Progress with a Q2 2026 target.